Compaction lets Claude summarize its past context in order to maintain continuity on long-horizon tasks. Anthropic's April 2026 agent harness article said that over several releases Claude had gotten better at choosing what to remember. On BrowseComp, an agentic search task, Sonnet 4.5 stayed flat at 43% regardless of the compaction budget it was given. With the same setup, Opus 4.5 scaled to 68% and Opus 4.6 reached 84%.